An editor at a small finance newsletter checks every number before an issue goes out. His recurring problem is a figure in a draft with no indication of when it was true or where it came from, such as a revenue number that could belong to either of two quarters. He asks whether a stock research tool for Claude will leave him with the same gap. The Equibles plugin, listed in the Claude marketplace for stock research on live market data, addresses this point in its listing, which describes its output as "every figure dated and sourced." That is the listing's own claim. It means each number should arrive with a date and a source attached, which is what the editor needs in order to trace it. The listing also says that filings come with line citations.